An application that runs agents on its own server and also makes Messages API requests needs two SDK clients. One talks to the self-hosted Claude Managed Agents server, and the other goes to the Claude API or to your inference provider. Sending everything through the first client fails, since the self-hosted server answers `404` for the Messages API and for other APIs that fall outside Managed Agents.